Margins are thin at a résumé-screening service for staffing agencies. Every request packs hundreds of applications into one prompt for Claude Fable 5 at $10 input and $50 output per million tokens, and the team has stayed put because it believes cheaper models hold less text.

Three current models match Claude Fable 5's 1M-token context window and 128K max output while costing less:

| Model | Input / output per million tokens | Knowledge cutoff |
| :-- | :-- | :-- |
| Claude Opus 5.6 | $4 / $20 | October 2026 |
| Claude Sonnet 5.6 | $2 / $10 | October 2026 |
| Claude Haiku 5.5 | From $0.10 / $0.50 | June 2026 |

Each cutoff is later than Claude Fable 5's January 2026. Haiku 5.5's figures are starting prices. Equal limits mean the large prompts still fit, and the team can run sample applications through each model to judge the results.